Checking from a shell which workspaces a federation rule is enabled in takes a rule ID and an `org:admin`-scoped OAuth access token, sent as the bearer credential. An Admin API key cannot serve as that credential. With the ID in `$FEDERATION_RULE_ID` and the OAuth token in `$ANTHROPIC_API_KEY`, run:

```bash
curl https://api.anthropic.com/v1/organizations/federation_rules/$FEDERATION_RULE_ID/workspaces \
    -H 'anthropic-version: 2026-10-21' \
    -H "Authorization: Bearer $ANTHROPIC_API_KEY"
```

This request goes to List Federation Rule Workspaces, a beta endpoint of the Claude API.